**Q: I'm new to this, so sorry if it's basic. When people say "a GitHub MCP server", is that GitHub itself, or something sitting in front of it?**

It sits in front of it. In the Model Context Protocol (MCP), each MCP Server acts as an interface to an outside service, and you can think of it as a wrapper around that service. The outside service might be GitHub, AWS, or a database. The wrapper provides pre-built tools, meaning functions that Claude can use and that someone has already implemented. A GitHub MCP Server, for example, can hold a `get_repos` tool, and when that tool runs, the MCP Server makes the call to GitHub.